**Decision guide: which Claude Code article from Anthropic fits your question**

**You want to bring AI into your software development life cycle (SDLC) and do not know where to begin.** Read "The path to an AI-native SDLC: where and how to start," dated December 17, 2026. It covers the prerequisites and gives three steps:

1. Agree on targets.
2. Find your biggest bottleneck.
3. Fix it with one team.

**You are deciding what kind of agentic loop to use.** "Loop engineering: Getting started with loops," from June 30, 2026, explains how the Claude Code team defines these loops. It names four kinds in a progression, with turn-based first and then goal-based, time-based and proactive, and it offers guidance on when each one applies.

**A large code migration is ahead of you.** The July 16, 2026 guide "How Anthropic runs large-scale code migrations with Claude Code" goes step by step through running such migrations with AI agents. Bun's Zig-to-Rust port, a million-line job, is included in it.

**Agents are producing code in large volume and it all needs review.** Turn to "How the Claude Code team does code review." The process it shares is meant for reviewing code at the volume agents produce it. At one end Claude verifies its own work, and at the other humans give approval in tiers based on risk. The article supplies a checklist for teams adopting the process.

As an example, a team that follows the December 17 steps and finds review to be its biggest bottleneck could take up the code review article next.